**Worked example: planning a three-segment clip under QuickDesign's narrative-arc rules**

Suppose a user asks Claude, working with the QuickDesign skill from the anthropics/claude-plugins-community repository, for a three-segment video. The skill's `narrative-arc.md` reference shapes the work as follows.

*Outlining.* No prompt is drafted yet. Claude starts from the storyline and writes one line per segment stating its beat, the step of the story that segment delivers. The reference supplies this outline as its own example:

- Seg 1: pointing at the panda.
- Seg 2: hand drops, turns to camera.
- Seg 3: smiles, slight wave.

*Holding the location.* When the prompts are written, all three end with a setting pin, a fixed phrase that keeps the place consistent across the cuts. Claude fills the placeholder with the specific details of the scene:

```
"in the same exact setting throughout — <scene tokens>"
```

*Handling Seg 3.* The last segment is the closer, and it has its own rule. Claude never reuses a "final pose" reference image, one showing the subject already at rest where the shot should finish. The reference claims that such an image leaves the Seedance video model (Seedance 2.0 in the QuickDesign CLI's model list) with nowhere to go, producing 11s of frozen output. The closer always gets two things:

1. An action-loaded reference, with the subject mid-gesture, such as pointing, mid-stride, turning her head or reaching toward an object. It can be generated with nano-banana-2 if needed.
2. Motion-verb action lines that describe concrete movement, for instance "She lowers her hand from the wall, takes a small step back, and gives a soft shrug-smile".